**`terminal_reason` on result messages**

`terminal_reason` is an optional field that version 0.2.91 of the Claude Agent SDK for TypeScript added to result messages. It exposes why the query loop terminated. Its values include `completed`, `aborted_tools`, `max_turns` and `blocking_limit`, and that list is not exhaustive. Version 0.2.91 also added `'auto'` to the public `PermissionMode` type.